Custom role permissions on a Claude Enterprise plan decide a member's access once a feature is enabled at the organization level. For a member whose role is "Custom," a grant from any one of their custom roles is enough, even if their other roles don't include the feature. The user-level setting comes last: the granted feature is available unless the member has disabled it in their own settings.